**Q: The Agent SDK workshop agent stops with "memory_store.json: Permission denied". I assumed memory went to some temp folder or my home directory, so why would permissions matter?**

It goes to neither. The memory system in Anthropic's anthropics/agent-sdk-workshop repository writes `memory_store.json` in the same directory as the code. If you cloned the repository into a read-only location, that write fails and you get the permission error.

The quick fix is to run this in the repo root:

```bash
chmod -R u+w .
```

The command recursively gives your user write permission on the current directory and everything under it, so make sure that you are in the repo root when you run it.